**Registering a place for OpenTelemetry spans in the Claude API**

An organization that wants the Claude API to export spans to an OpenTelemetry destination registers that destination with the API. The registered object is called a telemetry destination, and its endpoints are grouped under `/v1/organizations/telemetry_destinations`. Registration uses the `POST` method on that path, with no destination ID in it:

```
POST /v1/organizations/telemetry_destinations
```

The API reference names this request Create a Telemetry Destination.